**We already signed a BAA with our cloud provider, so I assume PHI traffic is fine under Enterprise Frontier Safeguards on Amazon Bedrock. Correct?**

That assumption is wrong. Do not use Enterprise Frontier Safeguards (EFS) for any traffic that includes protected health information (PHI). A Business Associate Agreement (BAA) with your cloud provider doesn't change this rule for a platform serving Claude to its customers through Amazon Bedrock.

Check separately whether your company has a BAA with Anthropic. If it does, EFS is not currently available for your organization on Amazon Bedrock. The two agreements have different effects: a cloud-provider BAA leaves PHI traffic off limits, and an Anthropic BAA makes EFS unavailable to the organization on Bedrock for now.